A container can give Claude Code more than one plugin seed, meaning a plugins directory prepared when the image is built. Order matters: if two seeds hold the same marketplace or plugin cache, the first one wins. Join the paths with a colon on Unix or a semicolon on Windows. A single seed needs only its path, such as `/opt/claude-seed`. Either value goes in the container environment variable `CLAUDE_CODE_PLUGIN_SEED_DIR`, shown here with two seeds on Unix (the second path is a placeholder):

```bash
CLAUDE_CODE_PLUGIN_SEED_DIR=/opt/claude-seed:/opt/team-seed
```